**Q: If `deniedModels` blocks the very model that Default uses in Claude Code, what does Default turn into?**

The managed settings `deniedModels` and `availableModelsMatch` (Claude Code v2.1.283 or later) both apply to the Default option. When either blocks the default model and you aren't enforcing an allowlist with `enforceAvailableModels`, Claude Code steps down in this order:

1. An unblocked version of the same model family
2. A permitted model in a lower-cost family: Sonnet, then Haiku
3. The first `availableModels` entry that names a permitted model

Should all three steps come up empty, a session on Default refuses to start, and the error names the key you need to fix.